A developer inherits a real-estate listing assistant built on the Claude API. A former colleague once mentioned that prompts were not stored, but nobody can say for certain. The app has also used features that keep data, and she would like to have some of it removed.

For the first question, she needs to confirm whether the organization has legacy zero data retention (Legacy ZDR). There are two ways: read the organization's contract terms, or ask its Anthropic account representative.

The second question goes to the same person. For data from features that are not ZDR eligible, a group that includes the Batch API and the code execution tool, the Anthropic account representative is the contact for discussing deletion options. One conversation can settle both points.